Marisol manages a community garden and has been working out the spring planting plan in a chat with Claude on her phone. The committee wants slides on Saturday, and she assumes she'll have to wait until she's at her laptop and retype everything into presentation software.

She can ask for the deck in the chat she already has open. Claude Slides is the feature that builds a slide deck when you ask for one in any conversation with Claude. It works on the web, in the desktop app, in the mobile app and in Claude Code.

Marisol could write, "Make a short deck of this planting plan for Saturday's committee meeting." The deck opens beside the conversation, and from there she can edit it, present it and download it.